**Self-test: does this Claude model keep earlier thinking blocks?**

With thinking enabled on the Claude API, an assistant turn can contain a thinking block before its text. Answer each question about what happens to that block on later turns, then check the key.

1. Is there one rule for every Claude model?
2. A developer passes earlier thinking blocks back to Claude Opus 4.5. Are they kept?
3. Which is the first Sonnet model that keeps them?
4. Do Claude Haiku 4.5 and Claude Haiku 5.5 behave alike?
5. What is the default on Claude Fable 5.2 and Claude Mythos Preview?
6. How is a kept block billed?
7. Can a default be reversed?

**Key**

1. No. It depends on the model: some keep previous blocks by default and others strip them.
2. Yes. Claude Opus 4.5 and later Opus models keep them. Earlier Opus models have them stripped automatically.
3. Claude Sonnet 4.6. Later Sonnet models also keep them, and earlier Sonnet models do not.
4. No. All Haiku models through Claude Haiku 4.5 have previous blocks stripped, while Claude Haiku 5.5 keeps them.
5. Both keep them, as do Claude Fable 5.1, Claude Fable 5, Claude Mythos 5.2, Claude Mythos 5.1 and Claude Mythos 5. The kept blocks count toward the context window like any other input tokens.
6. Its tokens are billed once as output tokens when generated. After that, the kept block is part of later requests' input and is billed as input tokens, like the rest of the history.
7. Yes. Thinking block clearing overrides the default in either direction.